**`policy_category` or `policy_categories`: is one a typo?**

*I've seen both spellings for Safety Case responses. Which is correct?*

Both are, at different levels of the respond request in the beta Safety Cases API. At the top level, `determination` rules on the whole Safety Case, and the plural `policy_categories` lists the confirmed categories. The optional `verdicts` list rules on single messages, and each entry holds an `item_id`, its own `determination`, and the singular `policy_category`.

```json
{
  "determination": "violation",
  "policy_categories": ["cyber"],
  "verdicts": [
    {
      "item_id": "msg_01XFDUDYJgAACzvnptvVoYEL",
      "determination": "no_violation",
      "policy_category": null
    }
  ]
}
```

A verdict's `policy_category` is one category or `null`. When that verdict is `no_violation`, it's always `null`. The top-level `determination` stays required even when you send verdicts.